Whose infrastructure runs an agent's tools, Anthropic's or the developer's? Claude Managed Agents supports both arrangements. In one, Anthropic hosts the container; in the other, tool execution shifts to infrastructure that the developer operates. The decision is recorded on the environment in the `config.type` field, where `"cloud"` selects Anthropic's infrastructure and `"self_hosted"` selects the developer's own.